An administrator who wants to cap token use in Claude Desktop on 3P finds three related settings under Limits, all of them supported by the Admin Console as well. The maximum number of tokens per window corresponds to `inferenceMaxTokensPerWindow`. The token cap window itself corresponds to `inferenceTokenWindowHours`. The token limit warning is configured through the key named `inferenceTokenWarningPercent`.